A code search with `find_standard_statement`, a Learning Commons Knowledge Graph tool used by the `k12-lesson-differentiation` skill, has this form:

```
find_standard_statement(code=<code>, academicSubject="<subject>")
```

The search is a prefix match, so it finds the code itself along with everything beneath it. A leaf code such as `3.NF.A.1` brings back only that one standard. A parent code such as `2.OA` brings back `2.OA` together with all `2.OA.*` standards. The skill uses this form when the source lesson or the teacher supplies a code.